**Who sets the beta header: the SDK or the caller?**

A valid key and a version header are not enough to call Claude Managed Agents, which is in beta. Code that builds HTTP requests by hand for agents, environments, sessions, vaults, deployments or deployment runs has to add the beta header itself. SDK code doesn't, because the matching `client.beta.*` methods add it automatically. Memory store calls fall outside this rule: they use a different value, `agent-memory-2026-07-22`, and fail with a 400 if both are sent. For the six resource groups above, the header is `anthropic-beta: managed-agents-2026-04-01`.